Thirteen tools sharing the `get_patient_` prefix are available when Claude is linked to an athenahealth medical record. Grouped by what their names refer to, tests and measurements appear in `get_patient_lab_results`, `get_patient_diagnostic_reports` and `get_patient_vitals_observations`, and encounters in `get_patient_encounters` and `get_patient_encounter_notes`. Conditions, medications and allergies appear in `get_patient_current_health_conditions`, `get_patient_current_medications` and `get_patient_allergies_and_intolerances`. The remaining five are `get_patient_care_plan`, `get_patient_goals`, `get_patient_info`, `get_patient_procedures` and `get_patient_vaccinations`. All of them belong to the athenaPatient MCP connector, found on the Claude marketplace under athenahealth (beta).